A contractor is wiring a low-code automation tool to a dental-supply reorder agent. The tool's "edit record" block asks him to pick an HTTP verb, and from habit he reaches for `PUT` or `PATCH`. He has two things to edit: an item attached to a session, and the setup that sessions run in.

Claude Managed Agents (beta) performs both updates with `POST`, sent to the path of the item being changed:

```
POST /v1/sessions/{session_id}/resources/{resource_id}   UpdateResource
POST /v1/environments/{environment_id}                   UpdateEnvironment
```

The trailing ID matters. Without it, `POST /v1/sessions/{session_id}/resources` is AddResource and `POST /v1/environments` is CreateEnvironment, neither of which edits an existing item. An archived environment is read-only. Each block also needs an API key, an `anthropic-version` header and `anthropic-beta: managed-agents-2026-04-01`.